# Why MCP servers check headers against the body

The Model Context Protocol (MCP) Streamable HTTP transport, revision 2026-07-28, carries some request information twice. The JSON-RPC body of each POST holds values such as the method and the tool name, and HTTP headers such as `Mcp-Method` and `Mcp-Name` mirror them. Two copies can disagree, and a disagreement is a security risk: a load balancer might route a request by its header while the MCP server runs whatever the body says. Any server that processes the request body therefore MUST reject a request whose header values differ from the corresponding body values.

Validation failure conditions include these three:

- One of the required standard headers (`MCP-Protocol-Version`, `Mcp-Method`, `Mcp-Name`) is absent.
- A header carries a different value from its counterpart in the body.
- A header value holds invalid characters.

The rejection has two mandatory parts. The HTTP status MUST be `400 Bad Request`, and the response MUST include a JSON-RPC error with code `-32020`, named `HeaderMismatch`. Despite the name, the code covers missing and malformed required headers as well as outright mismatches. It is allocated from the sub-range that the MCP specification sets aside for protocol-defined errors.

Suppose a client sends `Mcp-Name: foo` while the body names `bar`. The server can answer with status 400 and this body:

```json
{
  "jsonrpc": "2.0",
  "id": 1,
  "error": {
    "code": -32020,
    "message": "Header mismatch: Mcp-Name header value 'foo' does not match body value 'bar'"
  }
}
```